**Q: Claude Opus 4.7 costs the same as Opus 4.6, so I can just swap the model name and ship, right?**

The price matches, but the swap needs more care than that. Claude Opus 4.7 launched on April 16, 2026 for complex reasoning and agentic coding, at the same $5 / $25 USD per MTok (million tokens) as Claude Opus 4.6.

Two things differ from Opus 4.6: Opus 4.7 has an updated tokenizer, and it includes API breaking changes. As one example of what Opus 4.7 rejects, setting `temperature`, `top_p`, or `top_k` to a non-default value returns a 400 error.

Read the migration guides before you upgrade, then change the model to `claude-opus-4-7`.